Renting an excavator through a construction equipment marketplace involves a chain of checks. The assistant goes through nearby depots until one has the machine, and then fetches a delivery quote only if the depot is far from the job site. Today Claude is sampled, meaning asked to generate a response, after every single lookup.

Programmatic tool calling moves that chain into code. For multistep workflows, Claude's Python calls tools serially or in a loop with no sampling between calls, which saves tokens and latency. It also supports conditional logic: the code looks at an intermediate tool result, such as the depot's distance, and decides whether to request the quote.

On the Claude API this needs the code execution tool at `code_execution_20260120` or later, `"allowed_callers": ["code_execution_20260120"]` on the depot and quote tools, and a supported model such as `claude-sonnet-5`.